Priya leads a small backend team and has to pick a library for building a Model Context Protocol (MCP) server. Her spreadsheet has columns for stars, gut feeling and README length, and none of them settles the choice.

The SDKs Tiering System in SEP-1730, an MCP proposal created on 2025-10-29 and now Final, gives her better columns. It included a requirements matrix that computes an SDK's tier from three inputs:

1. Protocol feature support, measured by conformance tests as a percentage.
2. GitHub support stats, expressed in days.
3. Documentation quality, which is self-reported.

Priya can replace her columns with these three and read the tier as the result computed from them. She should note that the documentation rating is self-reported rather than tested. SEP-1730 is preserved as a historical record, so the current MCP specification and its changelog hold the authoritative requirements.